**I thought the add and remove workspace permissions were how you edit coverage on any telemetry destination. A colleague disagrees. Who's right?**

Your colleague. On Claude Platform on AWS, the action you need depends on the destination's **Workspaces** option:

- **Selected**: `AddTelemetryDestinationWorkspace` and `RemoveTelemetryDestinationWorkspace` work here, and only here. They act on the workspace in the route `/v1/organizations/telemetry_destinations/{id}/workspaces/{workspace_id}`.
- **All except**: the list is changed with `UpdateAccountTelemetryDestination`, which authorizes `POST /v1/organizations/telemetry_destinations/{id}`.

The update action is the broader grant. It's account-scoped, takes `Resource: "*"`, and belongs only with principals you trust with telemetry from every workspace and region in the organization.